A developer of an audit-export tool wrote a paging helper for the Compliance API Activity Feed, built on `before_id` and `after_id` cursors. She now wants to reuse it to walk the user list of a large Claude Enterprise organization.

The helper does not fit, because the Compliance API directory endpoints, such as List organizations and List organization users, paginate with a token. When a response has `has_more` set to `true`, she passes its `next_page` value back unchanged as the `page` query parameter:

```bash
curl --fail-with-body -sS -G \
  "https://api.anthropic.com/v1/compliance/organizations/91012d09-e48b-438e-a489-1bebfd8fa6f9/users" \
  -H "x-api-key: $ANTHROPIC_COMPLIANCE_ACCESS_KEY" \
  -H "anthropic-version: 2026-10-21" \
  --data-urlencode "limit=500" \
  --data-urlencode "page=page_8aW5kZXgicG9zaXRpb25fdG9rZW5fOTE0"
```

Her tool keeps two helpers: cursors for the Activity Feed, and a `page` token loop for the directory that repeats while `has_more` is `true`.